**List and update responses can understate Cyber Verification Program standing**

An end customer who is `active` in Anthropic's Cyber Verification Program may not look that way in every Claude API response. Listing user profiles or updating one can return `null`, or some status other than `active`, for that same customer. A `null` there therefore does not prove that the profile lacks a status in the program. Retrieving the individual profile is the only way to get the full answer. The value to read is `programs.cyber` on the beta `BetaUserProfile`, returned when no user-profiles beta header is sent.